**Q: Beginner question. When Claude's answer appears bit by bit in an app, is the app repeatedly polling the Messages API for more?**

What you're describing is streaming, and the Claude Messages API does it with server-sent events, a mechanism in which the server pushes a series of events to your client. With streaming enabled, the response arrives incrementally, and the model starts sending output before the whole answer is complete.

Your code can handle each piece as it comes in, updating the interface or doing other work in parallel. Users watch the output appear in real time, which can significantly improve how responsive the app feels. Implementation details are in the "Streaming messages" guide at https://platform.claude.com/docs/en/build-with-claude/streaming.